**Reading the colours in a model**

A senior reviewer at a private equity firm opens a workbook delivered by a headless agent run and wants to tell at a glance which numbers were typed in, which were computed and which came from elsewhere.

The xlsx-author skill, in the earnings-reviewer plugin of Anthropic's financial-services repository, tells Claude to follow a three-colour convention that mirrors the `audit-xls` skill. Blue marks a hardcoded input, a value entered directly. Black marks a formula. Green marks a link to another sheet or file. In the skill's `openpyxl` example, an input gets its colour this way:

```python
ws["C2"].font = Font(color="0000FF")           # blue = hardcoded input
```

Under this convention, the reviewer checks blue cells as assumptions, black cells as calculations and green cells as references to trace.